**Q: Go SDK, Managed Agents: how do I build a per-tool `configs` entry?**

Wrap the tool's own params type in the union struct `BetaManagedAgentsAgentToolConfigParamsUnion`, filling the arm that matches the tool. This is how the Go SDK represents an override in the `configs` array of `agent_toolset_20260401`, the prebuilt toolset in Claude Managed Agents. For `web_fetch` the shape is as follows, with `...` standing for your field values:

```go
BetaManagedAgentsAgentToolConfigParamsUnion{
    OfWebFetch: &anthropic.BetaManagedAgentsWebFetchToolConfigParams{...},
}
```

The union has an arm for each of the eight built-in tools: `OfBash`, `OfRead`, `OfWrite`, `OfEdit`, `OfGlob`, `OfGrep`, `OfWebFetch` and `OfWebSearch`. Each entry overrides one tool, so overriding both web tools takes one `OfWebFetch` entry and one `OfWebSearch` entry.